A script that manages tunnels through `/v1/organizations/tunnels` on the Admin API keeps working during a migration window, but that path is the older surface. Its replacement lives on the Claude API at `/v1/tunnels`. Migrating means changing the path, using the WIF scope `workspace:manage_tunnels`, and sending this header:

```
anthropic-beta: mcp-tunnels-2026-06-22
```

These are the terms of the June 22, 2026 move of the management API for MCP tunnels, which is in research preview.